How a Claude Code agent is reached from Slack can be read from its creation event in the Claude API's compliance feed, and three cases need telling apart. A trigger word means that mentions using it are routed to this agent. A value that is present but empty means the agent answers plain "@Claude" mentions, and a missing field means Slack cannot address the agent. The field is `slack_alias`, on `ccr_agent_created` activities from GET `/v1/compliance/activities`.